**Q: I always run `/compact` between tasks in Claude Code, on the theory that more history is better. I've finished a login page and I'm starting a reporting feature. Same routine?**

For a new feature, `/clear` is the better choice. `/compact` keeps a summarized memory of earlier work in the context, which is Claude's working memory. That helps when you are continuing the same feature, but you don't want the login conversation to introduce bias into the reporting work. `/clear` removes everything and starts from scratch with no memory of the previous session.

If there are things Claude should still know afterward, put them in your CLAUDE.md file, so it doesn't have to rediscover them from scratch.